**Q: I saved a custom Claude Approvals classifier at `.claude/classifiers/change_risk/def.yml`. What do I call it in my rules, just `change_risk`?**

Write `repo/change_risk`. A custom classifier, meaning a question about the change that you define in your own repository, takes its name from its folder, and rules in `.claude/approvals.yml` refer to it with the prefix `repo/`. Your folder is `change_risk`, so a condition that reads its answer looks like this:

```yaml
if: "repo/change_risk = low"
```

The classifiers that Anthropic provides are named differently: they are `claude/code_review` and `claude/diff`. All of this applies to the Claude Approvals public beta, which is open to organizations on Team and Enterprise plans.